Five minutes without a request is enough for a server-side conversation on the Messages API to expire, and deletion follows within 1 hour of its last use. These limits belong to message threads, the beta feature enabled by the `message-threads-2026-08-12` header. An agent loop that pauses for 10 minutes between requests finds its thread expired. Four platforms offer the feature: Claude in Microsoft Foundry, Claude Models on Google Cloud (Anthropic managed), Claude Platform on AWS, and the Claude API.